Making the law broadly accessible is the stated aim of Free Law Project, a 501(c)(3) nonprofit, as a Claude marketplace listing describes it. The organization both built and operates a plugin that connects Claude to its legal research platform and to millions of court records. That plugin appears in the marketplace under the name CourtListener.